`workflow.md`, titled "Detailed Workflow for Earnings Updates," is a reference file of the earnings-analysis skill. That skill belongs to the earnings-reviewer agent plugin in Anthropic's GitHub repository anthropics/financial-services, and the file sits at `plugins/agent-plugins/earnings-reviewer/skills/earnings-analysis/references/workflow.md`. It provides detailed step-by-step instructions for each phase of the earnings update process, beginning with a warning to always use the latest earnings data.